An existing deck may have a crowded slide, two slides that belong together, or a section that needs more visuals. Each problem can be fixed with one request: "Simplify the text on slide 3, it's too dense," "Combine slides 5 and 6 into a single summary," or "Make the recommendations section more visual." Improving a presentation step by step in this way is the iterative refinement use case of the Claude for PowerPoint add-in.